**My teammate just installed Claude Code in VS Code and her chat panel looks different from mine. Did my extension break, or do I have to reinstall it?**

A different appearance can come down to a setting. As of v2.1.339, first-time installs of the Claude Code extension in desktop VS Code get a particular default design for the chat panel. If your panel doesn't match that design, turn on the **New Look** setting to get it. Since your teammate installed for the first time, she is probably seeing that default, assuming she is on desktop VS Code with v2.1.339, so **New Look** is the setting to check on your side.